The sales forecast for a dog-grooming booking product shows 850 salons today and about 1,200 by next year. Each salon stores its service menus and breed guides for a Claude-powered receptionist, and the developer creates a separate workspace for every salon that signs up. She wants to know whether that plan has a ceiling.

It has a default one. An organization can have up to 1,000 workspaces by default, and an organization that needs more contacts its account team.

The design itself is the right one for the Claude Files API. Files are isolated by workspace, so one workspace per tenant (here, per salon) gives each salon's data hard isolation from the rest. Because every new tenant uses up one workspace, the developer counts salons against the 1,000 and gets in touch with the account team before the forecast crosses that number.